**Why Java tool-use code has a loop that only assigns a variable**

A loop whose entire body is `finalMessage = message;` looks odd, but it has a job in Java programs that use Claude's tools. Each pass replaces the previous message, so the variable holds the last one when iteration ends. The pattern exists because the Java SDK offers no `until_done()` shortcut on its beta tool runner, `BetaToolRunner`, which is the type of `runner` here.

```java
BetaMessage finalMessage = null;
for (BetaMessage message : runner) {
    finalMessage = message;
}
for (BetaContentBlock block : finalMessage.content()) {
    block.text().ifPresent(textBlock -> IO.println(textBlock.text()));
}
```